**Q: We onboard people to Zoom Phone in large groups and sometimes need to change properties on many of them at once. Which OAuth scopes do the bulk calls need?**

Bulk work on users falls under the `batch_users` scopes. The granular OAuth scopes reference in the Zoom plugin, from Anthropic's `knowledge-work-plugins` repository, lists two such Zoom Phone endpoints. Batch add users takes `phone:write:batch_users`, and Update multiple users' properties in batch takes `phone:update:batch_users`. Neither has an unsuffixed form; each is listed only with an `:admin` or `:master` ending:

```
phone:write:batch_users:admin
phone:write:batch_users:master
phone:update:batch_users:admin
phone:update:batch_users:master
```

For your case, adding a group of people is the `write` scope and changing their properties together is the `update` scope.